**Q: Let me check my understanding of the build-connector skill in Anthropic's Small Business plugin. If there's already a Claude connector or an MCP Registry listing for my tool, it just helps me connect that and never looks at Zapier?**

Yes. The skill's discovery file treats a match among Claude native connectors, found with `ToolSearch`, or a match in the MCP Registry as the answer. In its words, "guiding the owner through connecting it is the whole job, and the best outcome." The owner here is the small business owner working with Claude. Zapier is the second section of the search order, and the file sends Claude there only when neither the connector search nor the registry search turns up a match.